**I'm writing a runbook for connecting new MCP tools to agents on self-hosted Claude Managed Agents. Does the sequence of steps matter?**

It does, and the allowlist comes first. For each Model Context Protocol (MCP) server, your runbook should say:

1. Add the server's exact hostname under `mcp.allowed_hostnames` in the settings file.
2. Include the port, as in `mcp.example.com:443`, if that host also runs other services.
3. Apply the settings change.
4. Add the MCP server's URL to the agent using the MCP connector.

```yaml
mcp:
  allowed_hostnames:
    - mcp.example.com:443
```

Someone who jumps to step 4 while the host is still unlisted can't save the agent. The request fails with a `400` error whose message is `MCP server URL host "{host}" is not allowed`.